To see how the summary indexing and re-ranking pipeline did on each individual question, the July 2024 Claude Cookbook guide to retrieval augmented generation keeps a detailed table. Every row covers one evaluation question, under the columns `question`, `retrieval_precision`, `retrieval_recall`, `retrieval_mrr` (Mean Reciprocal Rank) and `e2e_correct` (the end-to-end result). The table is a pandas DataFrame named `df`, and Python saves it as the Level 3 CSV file:

```python
df.to_csv("evaluation/csvs/evaluation_results_detailed_level_three.csv", index=False)
```